Eight flagged responses can trace back to a single mistake. An agent on the Claude API runs for ten turns on a model with preserved thinking, where each thinking block must match the conversation that produced it, and the agent's code rewrites earlier history only at turn 3. Later requests keep replaying the invalidated thinking, so eight responses list `input_transformations` entries while the true break count is one. This repetition is how `drop_block` mode reports a lone edit.